**`--agent-llm` and `--user-llm` in the tau2-bench sweep**

`--agent-llm` and `--user-llm` are the two model flags on the `tau2 run` command used in Anthropic's "Picking the Right Model" workshop. In tau2-bench an agent talks to a simulated user over multiple turns, and each side has its own flag. The workshop's setup guide treats them differently during the sweep. `--agent-llm` is swapped for each cell in the grid of configurations. `--user-llm` stays fixed on Haiku so that the simulated user is a constant.

```bash
tau2 run \
  --domain airline \
  --agent-llm anthropic/<MODEL_UNDER_TEST> \
  --user-llm anthropic/claude-haiku-4-5 \
  --num-tasks 20 \
  --num-trials 1
```